How much audio should go out at once? Diego, who writes an announcement tool for warehouses on the Zoom Video SDK for Windows, needs a chunk size and a way to notice failed sends.

The send loop of the `VirtualMic` class, in the Zoom plugin's Send Raw Audio example in Anthropic's knowledge-work-plugins repository, uses 20 ms chunks of 640 16-bit samples at 32000 Hz, or 1280 bytes. It runs while the `m_sending` flag is set and `m_sender`, the SDK's audio sender pointer, is valid. Each send returns a `ZoomVideoSDKErrors` value that is compared with `ZoomVideoSDKErrors_Success`:

```cpp
ZoomVideoSDKErrors err = m_sender->send(
    buffer,
    BYTES_PER_CHUNK,
    SAMPLE_RATE
);

if (err != ZoomVideoSDKErrors_Success) {
    std::cout << "Audio send error: " << err << std::endl;
}
```

An error is printed and the loop moves on to the next chunk.